**Q: When our platform rejects a duplicate workload name, I thought any non-zero exit from the hook fails the session immediately. Does the code matter?**

The code changes the timing. Consider a re-opened session (messaged after its runner exited) in a Claude Code self-hosted environment, a public beta on Team and Enterprise plans, where the `spawn-runner` hook that submits on-demand runner workloads finds the workload already there. With exit 1, the session goes from **Queued** to **Failed** in the **Activity** tab only after 10 such requests in a row. With exit 2 or higher, it shows **Failed** right away. The spawn error is the tail of the hook's stderr. If the hook wrote nothing there, you see `exit` plus the code, such as `exit 1` or `exit 2`.